**Gateway sign-in for Claude Code with Claude for Government**

The gateway sign-in is how a user of the Claude Code command-line tool signs in to their agency's Claude for Government deployment, where Claude Code is in early access. It appears as the **Cloud gateway** screen. This sign-in is the only thing that delivers the organization's settings, which are set on the Claude for Government **Config** page, to the command-line tool. Claude Code fetches those settings from the gateway before each start, and it fetches them again every hour while it keeps running.